**Is the Linked status a reliable health check?**

*Our dashboard goes green when every customer reads **Linked**. I assumed that meant billing is fine.*

That status can hide one failure. Suppose you have turned off operator-only authentication, the Linked billing default (Claude Platform OAuth, in beta) that lets your operator service account bill customers without their tokens. If some code path still sends requests from the service account alone with `bill_to: "user_profile"` for a linked customer, each one is refused with `403 user_profile_not_billable`. The customer goes on showing as **Linked** the whole time.

Watch your logs for `user_profile_not_billable` alongside the status. An occurrence points to a request that needs the customer's own access token.